Every morning, a ski-trip planner on `claude-opus-4-8` gathers snow reports from a few resorts. After closing one resort's page, its code sends back only the tab that vanished, and it never says which remaining page is in front.

The Claude API's browser use tool (`browser_toolset_20260801`) expects a full picture instead. In the `browser_state` block that reports tabs, `tabs` lists everything open once the call has finished, never just the differences. Each entry gives `tab_id`, `title`, and `url`.

```json
{
  "type": "browser_state",
  "tabs": [
    { "tab_id": "tab-2", "title": "North Peak", "url": "https://example.com/north", "active": true },
    { "tab_id": "tab-4", "title": "Valley Run", "url": "https://example.com/valley" }
  ]
}
```

The closed tab is simply absent. If anything remains open, one entry and only one has `"active": true`. When the last tab goes, `"tabs": []` is valid.